"Check whether we were on the Expansion deal first," an account manager tells Claude. The trouble is that a CRM may hold many opportunities under that one word. Names such as "Renewal" and "Expansion" repeat, and path B of the roi-attribution skill, in the partner-built Common Room plugin, looks opportunities up by name. Path B is the spot check for 10 or fewer named deals, and it filters on `objectName`.

The skill therefore has Claude count the opportunities with that name first. A single match means the lookup can go ahead. If more than one matches, Claude has two options: add the Account group, using that account's domain, to the filter, or ask the account manager which opportunity she means.